During a Microsoft Foundry trial, a debate-practice app that trims old rounds from its chat history finds one of its beta headers refused. The header is `thinking-binding-controls-2026-08-01`, which enables thinking block-binding controls (`thinking.block_binding` plus `input_transformations`). Those controls are in beta on the Claude API, Claude Platform on AWS, Amazon Bedrock and Vertex AI, and unconfirmed on Foundry.

Wherever that header is rejected, the alternative is strip-and-retry, so the app needs that path in its code.

The developer shouldn't assume that dropping the header also removes the checks on edited history. History-editing enforcement follows its own rule, and on Claude Opus 5.6, Claude Sonnet 5.6, Claude Fable 5.2 and Claude Mythos 5.2 it is enforced for every account. If the debate app uses any of those four models, its trimmed histories are subject to enforcement.